`/employment-legal:worker-classification` is the command that invokes the worker-classification skill in Anthropic's employment-legal plugin (claude-for-legal repository). A description of the proposed working arrangement may follow the command; when none is given, the skill asks for details. It is meant for requests such as "we want to bring on a contractor", "is this a vendor or a temp" or "how should we classify this person".

```
/employment-legal:worker-classification
We want to bring on a data scientist for 6 months, working out of our
SF office, using our tools, embedded in our analytics team.
```